`-c`, `-a` and `-e` are the stdio options of `evaluation.py`, the evaluation script of the mcp-builder skill in Anthropic's anthropics/skills repository. They apply to locally run MCP servers that the script launches. `-c`/`--command` gives the command that runs the server, such as `python` or `node`. `-a`/`--args` gives that command's arguments, such as `server.py`. `-e`/`--env` passes environment variables in `KEY=VALUE` format.

```
stdio options:
  -c, --command         Command to run MCP server (e.g., python, node)
  -a, --args            Arguments for the command (e.g., server.py)
  -e, --env             Environment variables in KEY=VALUE format
```